# Connecting Claude to Maker Hardware over BLE

The Claude desktop apps for macOS and Windows can link Claude Cowork and Claude Code to small devices over BLE (Bluetooth Low Energy). With that link, a developer or maker can build hardware that shows permission prompts, recent messages and other interactions with Claude. The capability comes with conditions. The BLE API works only while the desktop app is in developer mode, it is meant for makers and developers, and it is not an officially supported product feature.

Anthropic explains its reasons in the README of the GitHub repository anthropics/claude-desktop-buddy. The company says it has been impressed by the creativity of the maker community around Claude, and it describes the lightweight, opt-in API as "our way of making it easier to build fun little hardware devices that integrate with Claude."

The repository holds both a protocol description and an example device. The description is REFERENCE.md, which documents the wire protocol, meaning the format in which the app and a device exchange data. It covers the Nordic UART Service UUIDs, the JSON schemas and the folder push transport. Someone designing their own device can work from that file and needs none of the repository's code.

The example is a desk pet that Anthropic built on ESP32. It lives off permission approvals and interaction with Claude, and its behavior follows what is happening on the desktop. When nothing is going on, it sleeps. When sessions start, it wakes. A waiting approval prompt makes it visibly impatient, and the user can approve or deny that prompt on the device itself.